# Worked example: following a new RBAC custom role through the Claude Compliance API

An admin sets up an RBAC (role-based access control) custom role named "Support Leads". Each step leaves a record in the Claude Compliance API activity feed, which is read with `GET /v1/compliance/activities`. The `role_id` field appears on all four activity types below and ties the steps together.

**Step 1: the role is created.** The feed records `rbac_role_created`, with the tagged ID in `role_id` and "Support Leads" in `role_name`. The pair is worth keeping, because a later `rbac_role_deleted` activity gives `role_id` without `role_name`.

**Step 2: permissions are added.** One request asks to add three permissions, so the feed holds three `rbac_role_permission_added` activities. Each has `action` (the action permitted on the resource), `resource_id` and `resource_type`. Suppose that the request is then retried. The retry records three more activities, since a request logs one per permission it asks to add, including any that the role already had. That rule keeps the audit record complete after a retry.

**Step 3: a capability grant is requested.** An `rbac_role_grant_updated` activity appears with `action` set to `"requested"` and the type of capability grant in `grant_type`. The other possible values of `action` are `"removed"` and `"unspecified"`. This record shows the admin's change to the role and nothing more. Whether the grant is currently in effect is reported separately.

**Step 4: the role is assigned.** The admin gives the role to a principal, the entity that receives it, and `rbac_role_assigned` is recorded. Its `principal_id` is the principal's tagged ID, and `principal_type` is account, group, or service_account.

The total is nine activities: one creation, six permission additions, one grant request and one assignment.